**I added `store.readiness_grace_seconds` to our Claude apps gateway config and some replicas won't boot. I figured older versions would just ignore a key they don't know.**

They don't ignore this one. The readiness grace period, which keeps `/readyz` reporting ready for a set time after Postgres stops answering, requires Claude Code v2.1.282 or later on the gateway server. An earlier gateway refuses to start when it finds `store.readiness_grace_seconds` in its configuration, so check the version on the replicas that failed. The safe order is to upgrade every replica to v2.1.282 or later first and add the key only afterward.